**Q: Is it true that Wiz's PDF parsing problem was known for years before anyone fixed it?**

Yes. Liron Levin, a software engineer on Wiz's Data Security Posture Management (DSPM) team, said in Anthropic's customer story that he had wanted to fix it for two years. The problem was a discrepancy in which different Wiz tools gave different results for the same PDF.

Cost was the obstacle. By Levin's estimate, manually porting the 50,000 lines of the 20-year-old Python library pypdf to Go would have taken two to three months of a highly specialized engineer's time. "No product manager would ever prioritize that," he said. The project stayed on the backlog until he tried it with Claude Code.